A catering company's customer database grants access in exchange for a token signed with the client's key. Its developer wants to register that key for Claude from code instead of by hand.

The Claude Tag API (beta, Claude Enterprise organizations only) adds an `oauth2_jwt_bearer` credential to a Claude Tag Bundle. In the Python SDK the call looks like this:

```python
from pathlib import Path
import anthropic

client = anthropic.Anthropic()

credential = client.beta.organization.claude_tag.bundles.credentials.create(
    "capp_011CZkZjLP1cWxj5EtMmdgbq",
    display_name="Customer records",
    allowed_hosts=["crm.example.com"],
    auth={
        "type": "oauth2_jwt_bearer",
        "private_key": Path("private-key.pem").read_text(),
        "token_endpoint": "https://login.example.com/oauth2/token",
        "issuer": "crm-client",
        "audience": "https://login.example.com",
    },
)

print(credential.id)
```

The positional first argument is the Bundle ID. The file must hold an unencrypted RSA private key in PEM format. Only the database host appears in `allowed_hosts`; `login.example.com` isn't needed, because Claude Tag makes the token request. Requests need an Enterprise Admin API key, and the response leaves `private_key` out of `auth`.